A team lead at a furniture retailer inherits a customer-support app for Android and a pile of vague bug reports. She wants one checklist of known failures before assigning work.

The Zoom plugin, a partner-built Claude plugin in the anthropics/knowledge-work-plugins GitHub repository, has such a list. The plugin is meant for planning, building and debugging Zoom integrations, and its contact-center skill contains an Android troubleshooting guide at `skills/contact-center/android/troubleshooting/common-issues.md`. The guide covers five common problems with the Zoom Contact Center Android SDK, giving each a cause and a fix:

1. The SDK works inconsistently across screens.
2. `NoClassDefFoundError` or viewBinding errors appear.
3. The video or chat UI does not open.
4. Events do not fire.
5. A rejoin link opens the browser but not the app.

She can sort each report under the matching symptom, then hand the developer the listed cause and fix.